**Should I request 0–1000 coordinates from Claude?**

*My habit is to ask for boxes on a 0 to 1000 scale so they're independent of resolution. I assumed that's the right way to prompt Claude too.*

Drop that habit for the Claude API. Claude handles requests for normalized coordinates (values scaled to a fixed range such as `0` to `1000`) poorly. It does best with absolute pixel coordinates, and your prompt should ask for them by name:

```text
Return the bounding box of each table as [x1, y1, x2, y2] (top-left and bottom-right corners) in pixel coordinates.
```

If the rest of your system wants normalized values, do that conversion in your own code after the pixels come back. Divide by the dimensions Claude resized the image to, not the padded dimensions.